Two questions about a contract, one on termination and one on payments, can go to Claude as two independent Messages API requests while the PDF is uploaded a single time. The Claude Files API returns an ID for the upload, and each request repeats it as the `file_id` of a `"document"` block.

```python
uploaded = client.files.upload(
    file=("contract.pdf", open("contract.pdf", "rb"), "application/pdf"),
)

for question in ["What is the termination clause?", "Summarize the payment schedule."]:
    response = client.messages.create(
        model="claude-opus-5-6",
        max_tokens=16000,
        messages=[{
            "role": "user",
            "content": [
                {"type": "text", "text": question},
                {"type": "document", "source": {"type": "file", "file_id": uploaded.id}},
            ],
        }],
    )
```

Use Python SDK 0.124.0 or later without a beta header. Amazon Bedrock and Google Vertex AI lack the Files API.